Triggering and monitoring a CI build from a Claude Code plugin command is modeled as a four-step process in Anthropic's anthropics/claude-plugins-official repository: Validation of prerequisites, Trigger via the github-actions MCP server, Monitor, and Report. The steps form the Markdown body of `commands/ci/build.md`, whose YAML frontmatter sets `name: build` and a `description`, in the enterprise-devops sample from the advanced example of plugin-dev's plugin-structure skill. Its Trigger step includes this call:

```javascript
// Uses github-actions MCP server
const build = await tools.github_actions_trigger_workflow({
  workflow: 'build.yml',
  ref: currentBranch
})
```